A genealogy assistant keeps chat rows in a database and leaves internal notes out when it builds each request for Claude Fable 5.2. Its developer looks up database row 7 after a report of lost reasoning and lands on the wrong message.

The report is `input_transformations`, which the Claude API returns under the `thinking-binding-controls-2026-08-01` beta header for preserved thinking, the check that binds `thinking` blocks to their conversation. An empty array, `[]`, means that no block was dropped and none failed. Otherwise there is one entry per affected block, of type `thinking_dropped` or `thinking_mismatch_allowed`:

```json
{"type": "thinking_dropped", "path": "messages.7.content.0", "reason": "prefix_binding_mismatch"}
```

The `path` indexes the `messages` array exactly as the client sent it, not the app's own storage. Saving the outgoing request body lets the developer resolve the path against the right list.